For Atlassian Forge workflows, the Claude marketplace carries a plugin that packages Forge-focused skills together with Forge MCP configuration in a single bundle. The marketplace summary for it reads "Forge app builder skill bundle with Forge MCP configuration for Atlassian Forge workflows." Developers looking for this plugin will find it under the name Atlassian Forge Skills.